The tool names `start_transform_job`, `start_extraction_job`, `check_job_status`, `get_job_results`, `request_file_upload_url` and `suggest_extraction_schema_for_file` belong to one plugin in the Claude marketplace on claude.com. Together they make up the six tools of Unstructured Transform, which converts documents into Markdown, element-level JSON, HTML or plain text and can also extract structured JSON from a document against a schema.